The Semrush plugin's listing in the Claude marketplace sets out seven things that it says users can do. Five come in one sentence: target the right keywords, audit domains, track competitor performance, close backlink gaps and fix technical issues. The next sentence adds two more, which are tracking paid search moves and catching market shifts early. A backlink is a link to a site from another site.